Evidence, not the calendar, decides when a team leaves trial mode in Anthropic's On-Call Kit. The humans who handled the incidents must judge a consecutive run of diagnoses helpful, at least 10 in the template's placeholder, and no diagnosis may ever be graded 🚫 Harmful. A review (extend, fix or abandon) is mandatory after two weeks at most, and too few alerts means extending instead of promoting. Meanwhile humans respond as usual, and diagnoses go to a review channel for daily grading. `eval/replay.md` calls this stage the shadow period and holds its canonical exit bar.